**Q: We run a gateway that sends many customers' traffic to the Claude API from one organization. If one of them misbehaves, can enforcement land on that customer and not on all of us?**

User profiles exist for this case. A user profile, managed at `/v1/user_profiles`, represents one end customer, and it lets you attribute Claude API requests to that customer. A safety enforcement action can then apply to the customer instead of your entire organization. The feature is meant for code that serves end customers: platforms, gateways and resold API access. Register each customer once, then send its ID as the `anthropic-user-profile-id` header on each of its requests. Any request that carries no profile isn't attributed to a customer.